Apparent hallucination in Claude Code is usually a context problem rather than a model problem, according to the Claude Code champion kit. Three steps typically resolve it. The first is @-mentioning the relevant files, with references such as `@file` or `@directory/`. The second is running `/init`, which generates a `CLAUDE.md` file for the repository. The third is providing the actual error output. Re-running the original prompt with proper @-context demonstrates the difference.